**What a tres-recon-gaps action button does on click**

An action button in the tres-recon-gaps dashboard (either "↳ Plug" or "⟳ Auto-fill") does three things when clicked. It copies its prompt to the clipboard, it briefly shows "✓ Copied", and it raises a toast, a small notification, at the bottom-right of the page. The toast reads: "Prompt copied — paste it in the Claude chat to resolve this gap." The dashboard comes from the tres-recon-gaps skill in the TRES Finance plugin for Claude Code.